**`runner.close()` on a Claude tool runner**

`runner.close()` is the call to make on a Claude Python SDK tool runner that you have stopped and won't resume. A tool runner is the object returned by `client.beta.messages.tool_runner()`, which loops between Claude and your tools. With OpenTelemetry tracing on (in beta), closing the runner also ends the `anthropic.messages.tool_runner` span that covers the loop. Below, `get_weather` is a function decorated with `@beta_tool`.

```python
runner = client.beta.messages.tool_runner(
    model="claude-sonnet-5-5",
    max_tokens=500,
    tools=[get_weather],
    messages=[{"role": "user", "content": "Weather in San Francisco? One sentence."}],
)
# after stopping the runner for good:
runner.close()
```